"Confirm with owner" is a marker used in the thresholds file of the growth-pulse skill, part of Anthropic's small-business plugin in the anthropics/knowledge-work-plugins repository. The file holds default green, yellow and red cutoffs for the skill's report, called a pulse. Any threshold still carrying the marker should produce a one-line note at the top of the first pulse, so the business owner knows to correct it.